`toolsFence`, in `src/brief.ts` of the Chat SDK × Claude Managed Agents quickstart, is the code behind the tool-call trace kept at the end of each research turn. The trace is a fenced code-block message labeled `tools` (opened with ` ```tools `), which the page renders as a collapsible list. On replay, the trace is re-derived from the Managed Agents session's event log. After it comes a Chat SDK JSX card titled "Brief ready", defined in `src/card.tsx`; in the browser, the page renders the card's web fallback as a styled card.